**Review of a draft migration plan: Claude Science on Enterprise**

An Enterprise admin whose organization uses custom roles and had the standalone Claude Science app turned on drafted this plan for Claude Science (beta) in Claude. The reviewer's comments follow each line.

> 1. Turn on **Connect to SSH hosts** only for the roles that had the app.

Too narrow. An organization with custom roles that had the app turned on needs **Connect to SSH hosts** on every role that needs SSH, and roles that didn't have the app are included.

> 2. Set up the package mirror again for members' computers.

Unnecessary in most cases. The organization's package mirror carries over to the virtual machine on members' computers. Only HIPAA organizations are excluded from that carry-over.

> 3. Tell members that everything they add follows our project retention settings.

Overstated. Added projects and the chats inside them follow the organization's data retention settings for projects, but artifacts, skills, memories, and similar items may follow different rules. A Team organization would differ again, with added copies kept under Anthropic's standard data retention practices.

> 4. Assume all app work ends up in our Claude account.

Only work that members add is stored there. Work that isn't added stays where it is.

> 5. Reapply for the Life Sciences Verification Program (LSVP).

Remove this step. LSVP access carries over and the organization's approval stays in place. On Enterprise, access still follows the custom roles that the program is assigned to, so those role assignments are the thing to check.